Pseudo-streaming over Zoom Scribe file uploads, where short browser microphone chunks are sent one after another, comes with a guardrail in the Scribe skill of the partner-built Zoom plugin (anthropics/knowledge-work-plugins). The skill says it is not the preferred production design for live audio capture. It should be used only when a lightweight browser demo or rough incremental transcript is acceptable, and avoided when stable low-latency live transcription, lower overhead or stronger continuity across utterances is needed. For true live media streams, low-latency server ingest or continuous in-meeting audio, the skill says to use `rtms`.